**Does `type` change between approved and pending entries when I list connector requesters?**

It stays the same. Every entry in the `data` array of the Claude API's List Connector Request Requesters response carries `"type": "connector_request_requester"`. The field names the kind of object and says nothing about the outcome. To tell requests apart by outcome, read `status`, which is `pending` until the request is decided and then `approved` or `denied`.

Keep the entry's `type` separate from the `type` inside nested objects: the `actor` object has its own, `"user_actor"`. This endpoint is part of the beta Connectors API, available to Claude Enterprise organizations only (excluding those with HIPAA readiness enabled), and it requires the `anthropic-beta: ce-connectors-2026-09-16` header.